**Persistence Layer (Zoom plugin, Contact Center architecture)**

The Persistence Layer is the fourth layer of the Zoom Contact Center architecture in the partner-built Zoom plugin from Anthropic's knowledge-work-plugins repository. It has two parts. One is a transient state cache kept per engagement, which can live in frontend local storage or in a backend session store. The other part is optional: backend persistence for long-running workflows and compliance logging.